The shares list of the Claude Enterprise Plugins API, `GET /v1/organizations/plugins/{plugin_id}/shares`, answers differently depending on who owns the plugin. For a member-owned plugin that its owner has not shared, it returns an empty list. For an organization-owned plugin, it returns `404`, because shares exist only on member-owned plugins. The list is paginated, and an empty page represents the whole list only if its `next_page` is `null`.